Multi-step analysis often spans several Claude API requests: one cleans a CSV file and a later one plots it. For the later request to find that file, both must use the same sandboxed code execution container. Files carry over in a reused container, and Python variables carry over with programmatic tool calling, where Claude's script invokes tools from inside the container. The value that links the requests is `container.id`, taken from a response and passed in the requests that follow.